A third-party application or service might use artificial intelligence chiefly for research, analysis, drafting, summarization, automation, or similar tasks in five fields: legal, audit, tax, compliance, or accounting. When that work is its primary purpose, it falls into a category that users of the CoCounsel Legal connector for Claude must keep Thomson Reuters content away from. The connector's Usage Terms, on its Claude marketplace listing page, name this category "Professional AI Tool."